To reach a severity guess when a team's oncall memory offers no levels, or to argue for one, Claude can work through four considerations in a rough sequence. Breadth of user impact comes first, followed by whether the problem is growing. Next is any risk to data, money or safety, and last is whether a workaround exists and margin remains. The sequence comes from the `incident-investigate` checklists in the claude-tag-oncall plugin.